Tasks for teammates in a Claude Code agent team work best as self-contained units that produce a clear deliverable, such as a function, a test file, or a review. Agent teams are an experimental feature, disabled by default, in which a lead session assigns work to independent Claude Code instances called teammates. Sizing can go wrong in two directions. When a task is too small, coordination overhead exceeds the benefit. When it is too large, the teammate works too long without check-ins, which increases the risk of wasted effort.